Three results prove that a tool connected with Claude's own account works in Claude Tag, the Slack product for Team and Enterprise plans: Claude lists the tool, Claude returns data from it, and the request shows up in that tool's audit log under Claude's account. To get the list, open a new Slack thread and post:

```text
@Claude what can you access from this channel?
```

To get data, follow with a small read-only task: the five most recent issues from an issue tracker, a row count from one data warehouse table, the newest open tickets from a support tool, or a document store file located by name.